**Approving a command marked `Dangerous rm operation not ruled out`**

`Dangerous rm operation not ruled out` is the Claude Code prompt reason for a command that the shell may read differently than Claude Code parsed it. Claude Code handles such a command as a critical-path removal, the treatment given to an `rm` or `rmdir` aimed at a protected directory, according to your permission mode. Three mechanisms can't approve it: a `Bash` or `Bash(*)` allow rule, the sandbox's auto-allow mode, and a `PreToolUse` hook returning `"allow"`. Read the command, then approve the prompt. If the command was denied, you can run it in your own shell.